The operations assistant at a ski resort runs all day in one long conversation, and its developer lists everything that might change along the way, hoping none of it forces a reprocess of the history.

Four items on the list have a form that preserves the Claude API prompt cache, each on its own set of supporting models. Tools come and go through `tool_addition` and `tool_removal` blocks. System prompt edits become a `"role": "system"` message inside `messages`. Per-turn reminders use `clear_at: "next_user_message"`. An `effort` change travels in a system message carrying `output_config`. All but the plain system message need a beta header.

Two items have no such form. Switching models loses the cache because caches are model-scoped. A thinking block that the API drops on a request changes the messages cache from that block onward, though the tools and system caches remain intact.